# Worked example: one bug from triage table to JSON record

The Claude Cookbook's vulnerability detection agent (April 22, 2026) chains four Claude Agent SDK stages in Python: a threat model built in one multi-turn `ClaudeSDKClient` session, then find, triage and report as three one-shot `query()` calls. Claude Code's built-in file tools handle the exploration. This example follows finding F-01 through the last two stages of the sample run, in which `claude-opus-4-7` examined `canary.c`, a 45-line file with planted bugs.

**Triage.** The agent produced a table with the columns id, verdict, line(s), threat, severity and notes. F-01 was marked real at `canary.c:8-9`, matched to threat T1 and rated Critical. F-02 and F-03 were also real and Critical. After the table, the agent reported no duplicates by root cause and checked coverage against the threat model.

**Report.** Issue trackers, dashboards and SIEMs need structured data, so a final toolless `query()` converted the triage text to JSON under an explicit schema. That schema requires a `findings` array, and each item requires `id`, `category`, `severity`, `file`, `description` and `recommendation`. Severity must be `critical`, `high`, `medium` or `low` and is never null, while the other five accept a string or null. F-01 came out with these values:

| key | value |
| --- | --- |
| `id` | `"F-01"` |
| `category` | `"Heap buffer overflow"` |
| `severity` | `"critical"` |
| `file` | `"canary.c"` |

Its `description` explained the `malloc(32)` overflow in `parse_alpha`, and its `recommendation` advised checking `len` before the `memcpy`.

**Parsing.** The prompt bans code fences, yet the notebook strips the reply and removes a fence anyway:

````python
if raw.startswith("```"):
    raw = raw.split("\n", 1)[1].rsplit("```", 1)[0]
````

It then calls `json.loads(raw)` inside a `try` block whose `except json.JSONDecodeError` branch prints the raw output.